**Reaching an organization's member limit in the Claude API**

When an organization has hit the member limit Anthropic set for it, the Claude API's Organization endpoints report the condition with HTTP status 400. The count measured against that limit is not only current members: invites that are still pending are counted too. An organization can therefore be at its limit partly because of outstanding invites. The error code that identifies this situation is `org_member_limit_exceeded`.